Claude clones a GitHub repository and pushes changes back to a new branch during a Claude Code cloud session, yet the user's GitHub credentials are never placed directly inside the remote environment where that work happens. The arrangement that makes this possible is a secure proxy, which handles the user's GitHub authentication for the session.